`ListAutoPaging()` in Go, `Paginate()` in C#, `autoPager()` in Java, `pagingEachItem()` in PHP, `auto_paging_each` in Ruby and `auto_pager()` in Rust each iterate over Workload Identity Federation (WIF) list results in the Anthropic SDKs, fetching further pages of service accounts, issuers or rules on demand. TypeScript does the same with `for await`, and Python with a plain `for` loop. The `ant` CLI also fetches further pages.

```python
client = anthropic.Anthropic()

issuers = client.organization.federation.issuers.list(limit=20)

for issuer in issuers:
    print(f"{issuer.id}: {issuer.name}")
```